**Starting, looking up and listing message batches in TypeScript**

Making a new message batch is a POST to /v1/messages/batches, and a GET on that same path yields a `MessageBatchesPage` of batches. Looking up one batch is a GET to /v1/messages/batches/{message_batch_id}. Creation and single lookup each give back a `MessageBatch`. Anthropic's TypeScript SDK nests all three operations beneath messages, as `create`, `list` and `retrieve` on `client.messages.batches`.

```ts
// POST /v1/messages/batches
client.messages.batches.create({ ...params })
// GET /v1/messages/batches
client.messages.batches.list({ ...params })
// GET /v1/messages/batches/{message_batch_id}
client.messages.batches.retrieve(messageBatchID, { ...params })
```